**Equity and the financial close: which assertions does Anthropic's audit-support skill list for each?**

The same three appear for both, written in a different order. For equity, the audit-support skill in Anthropic's finance plugin lists completeness, accuracy and presentation. For financial close/reporting, it lists presentation, accuracy and completeness. These are the only two of the eight rows in the skill's table of relevant assertions by account type that include presentation. The table supports SOX 404 scoping, the step in which management identifies significant accounts and the assertions relevant to them.